**How to authenticate an HTTP MCP server in a Claude Code plugin**

An HTTP server for the Model Context Protocol (MCP) is reached through standard HTTP requests. The MCP server types reference, part of the mcp-integration skill in the plugin-dev toolkit (anthropics/claude-plugins-official), names four typical uses for this type: REST API backends, internal services, microservices and serverless functions.

*Step 1: Pick a header pattern.* Credentials go in a `headers` object, and the reference shows three patterns. The token-based one sends a bearer token:

```json
{
  "headers": {
    "Authorization": "Bearer ${API_TOKEN}"
  }
}
```

The API key pattern uses `"X-API-Key": "${API_KEY}"` instead. Custom auth sends two headers together, `"X-Auth-Token": "${AUTH_TOKEN}"` and `"X-User-ID": "${USER_ID}"`.

*Step 2: Make the URL a variable if the plugin runs against more than one environment.* The same entry can then point at a development or a production server:

```json
{
  "api": {
    "type": "http",
    "url": "${API_URL}",
    "headers": {
      "Authorization": "Bearer ${API_TOKEN}"
    }
  }
}
```

In the plugin-dev example, development sets `API_URL=http://localhost:8080/mcp` and production sets `API_URL=https://api.example.com/mcp`.

*Step 3: Apply the HTTP best practices.* The reference gives five: use HTTPS for all connections, keep tokens in environment variables, add retry logic for transient failures, handle rate limiting, and set appropriate timeouts. The `${API_TOKEN}` reference in the configuration above follows the second of these.